# How to hide your app when a Zoom Client View meeting starts

The partner-built Zoom plugin in the GitHub repository anthropics/knowledge-work-plugins includes a reference skill named `build-zoom-meeting-sdk-app`. One of its critical web notes concerns what happens to your own page once a meeting opens through the Zoom Meeting SDK.

**Step 1. Confirm which view you are using.** The Meeting SDK for web has two UI options. Component View is an extractable, customizable UI that embeds the meeting in a div. Client View is the full-page Zoom UI experience. The technique below is written for Client View, because Client View takes over the whole page, and the skill says to hide the host app's interface when the meeting starts.

**Step 2. Mark the page as being in a meeting.** `ZoomMtg` is the global object for Client View. Inside the success callback of `ZoomMtg.init`, add a class called `meeting-active` to both the root element and the body:

```javascript
// In ZoomMtg.init success callback:
document.documentElement.classList.add('meeting-active');
document.body.classList.add('meeting-active');
```

**Step 3. Add two CSS rules keyed to that class.** Here `.your-app` stands for the element that holds your own interface:

```css
body.meeting-active .your-app { display: none !important; }
body.meeting-active { background: #000 !important; }
```

The first rule removes your interface from display while the body carries `meeting-active`. The second turns the body's background black. Both declarations are marked `!important`, and both selectors depend on the class being on `body`.